Two data sets must be in place before a first full run of Anthropic's Claude for Healthcare fraud-detection skill. One is roughly 2GB of reference data, downloaded once into `data-cache/` by this command, issued from `skills/fraud-detection`:

```bash
node scripts/fetch-reference.js 2026q3
```

The other is the user's claims extract, loaded into `corpus.duckdb` by following LOAD-CLAIMS.md. With both ready, the user starts `claude`, can follow the per-finding fan-out as it happens through `/workflows`, and invokes the skill itself with `/fraud-detection`.